**`Field` constraints on MCP tool parameters**

`Field` constraints attached to a tool's parameters in the Python SDK for the Model Context Protocol (MCP), version 2.4.0 or higher, become part of that tool's input schema, the description of the arguments it accepts. The SDK also enforces them: a call that breaks a constraint is rejected before the tool's code runs. In the weather server's `get_forecast` tool, `ge=-90` and `le=90` bound the latitude, and `ge=-180` and `le=180` bound the longitude.

```python
latitude: Annotated[float, Field(ge=-90, le=90, description="Latitude of the location")],
longitude: Annotated[float, Field(ge=-180, le=180, description="Longitude of the location")],
```